`RotateWebhookSecret` authorizes `POST /v1/webhooks/{id}/regenerate_signing_secret` on Claude Platform on AWS. The AWS IAM wildcards `aws-external-anthropic:Create*`, `Update*`, and `Delete*` do not match it, so a policy that denies those patterns leaves secret rotation allowed. Blocking every write route under `/v1/webhooks` takes a deny on four actions:

```text
aws-external-anthropic:CreateWebhook
aws-external-anthropic:UpdateWebhook
aws-external-anthropic:DeleteWebhook
aws-external-anthropic:RotateWebhookSecret
```